**`WebIdentityToken` in the `boto3` STS response**

`WebIdentityToken` is the response field that holds the AWS-signed identity token after a Python `boto3` call to `get_web_identity_token`. For Claude API Workload Identity Federation, the request and the lookup are:

```python
import boto3

sts = boto3.client("sts", region_name="us-east-1")
resp = sts.get_web_identity_token(
    Audience=["https://api.anthropic.com"],
    SigningAlgorithm="RS256",
    DurationSeconds=300,
)
token = resp["WebIdentityToken"]
```

`Audience` takes a list, even for this single value. The client is pinned to a region because the API exists only on regional STS endpoints.